An all-symbolic conceptual item ends up measuring procedure instead of understanding. For that reason, a K–8 conceptual check needs one or more items built on, or describing, a number line, tape diagram, area model or other diagram. Procedural checks have a parallel need, met by a show-your-work prompt, a partly finished problem or a worked example containing an error for students to locate. Whatever representational form the confirmed component names takes precedence. Claude gets these requirements from Anthropic's `k12-check-for-understanding` skill.